`github.com` is download-only in a Claude Cowork task that can reach it. Over HTTPS, `git clone`, `git fetch` and `git pull` work. Blocked are `git push`, other uploads, Git LFS and SSH remotes (`git@github.com:`). The restriction doesn't apply with **Which sites to allow** set to **Any website** on individual plans, with **Domain allowlist** set to **All domains** on Team and Enterprise, or when an organization deploys Claude Desktop with its own model provider. It isn't a security boundary, so don't rely on it alone to keep data inside the virtual machine.